Workspace roles, such as Workspace Developer or Workspace Admin, are not assigned when Claude is used through Claude Platform on AWS or Claude Models on Google Cloud (Anthropic managed). Workspace members aren't assigned either, and this holds in the Claude Console too. On both platforms, permission to call the API in a workspace is controlled by the cloud provider's identity and access management (IAM).